# Five mistaken beliefs about paused Managed Agents budgets

Claude Managed Agents (beta, header `managed-agents-2026-04-01`) can cap a session's list cost, its spend at public list rates. At the cap the session pauses with `budget_reached`. Each belief below about that pause is wrong.

**"Returning the tool result will get the agent moving."** A `user.tool_result` or `user.custom_tool_result` is accepted at the cap and recorded, yet it prompts no model request. The session stays paused at its budget.

**"My interrupt was lost, because I can't find it."** A `user.interrupt` sent when all threads are paused at the cap is accepted but never listed among the session's events. It stops no thread, as each one has already paused. Only changing or removing the budget lets the session continue.

**"So an interrupt at the cap does nothing at all."** It can pause open workflow runs. A run paused by an interrupt, including one sent at the cap, remains paused through a budget update and gets no `workflow_run.status_running` event from it. Update the budget first, then send a `user.message` that asks the agent to continue its runs.

**"I can drop the budget now and add one back tomorrow."** Updating the session with `"budget": null` does resume the work that the budget paused, and the `session.updated` event shows `budget` as `null`. In Python:

```python
unbudgeted_session = client.beta.sessions.update(session.id, budget=None)
```

The step cannot be reversed. That session can never take a new budget, so change the cap if a limit should remain.

**"Summing the threads tells me how close the cap is."** Thread retrieval responses do carry `list_cost` and `active_seconds` in each thread's `usage`. Those values are rounded independently and omit the session's running-time cost, so they do not total exactly to the session's `list_cost`. Enforcement uses the session figure.